A team building a podcast show-notes generator in Go receives Claude's reply incrementally and wants the finished result at the end. One developer guessed at a method name, wrote `stream.GetFinalMessage()`, and the build failed.

That method does not exist. The stream from `client.Messages.NewStreaming` in the Anthropic Go SDK has no `GetFinalMessage()`. The SDK's way to get the final message is accumulation: each streamed event is passed to `message.Accumulate`, which builds up an `anthropic.Message`.

```go
// params is an anthropic.MessageNewParams
stream := client.Messages.NewStreaming(ctx, params)
defer stream.Close()
message := anthropic.Message{}
for stream.Next() {
    if err := message.Accumulate(stream.Current()); err != nil { log.Fatal(err) }
}
if err := stream.Err(); err != nil { log.Fatal(err) }
```

The fix for the team is to delete the guessed call, start from an empty message before the loop, and accumulate on every pass. When this code finishes without an error, the full show notes are in `message.Content`.